# Decision guide: Outlook scopes for the local Microsoft 365 connector

Decide what Claude should do with mail and calendars in Claude Desktop, then list the matching Microsoft Graph scopes in the `scope` field of the local Microsoft 365 connector's entry and consent them on the app registration.

**Only finding things.** No write scope is needed. Claude searches mail with `outlook_email_search` and events with `outlook_calendar_search`, finds free meeting times with `find_meeting_availability`, and finds open slots with specific participants through `outlook_find_available_time`.

**Preparing and tidying mail.** Choose `Mail.ReadWrite`. It covers creating, updating, and deleting drafts, trashing, untrashing, and deleting messages, and applying or removing categories on messages. Marking messages read or unread comes with it in Claude Desktop 19.39161.0 or later.

**Sending.** `Mail.Send` enables sending mail, sending drafts, and forwarding. The last two run pre-send checks that also require `Mail.Read`, `Mail.ReadWrite`, or `Mail.Read.Shared`. The standard read set already contains one of these.

**Mailbox housekeeping.** For creating and deleting mail filters, managing categories, and configuring automatic replies, grant `MailboxSettings.ReadWrite`.

**Managing the calendar.** `Calendars.ReadWrite` lets Claude create, update, delete, and respond to events.

Approval is a separate question from scope. Outside Auto mode, the default is that Claude asks the user before each call to a write tool, and administrators can change a tool's approval state with `toolPolicy` in the same entry. The prompt can offer an approval that lasts beyond one call, but not for eleven tools: `outlook_delete_event`, `outlook_respond_to_event`, `outlook_set_vacation`, and the connector's eight send tools. A Code session in bypass permissions mode (Claude Desktop 20.12914.0 or later) prompts only for those eleven.